# Decision guide: managed settings or managed CLAUDE.md in Claude Code?

Administrators who roll out Claude Code have two central controls. Managed settings are configuration that the client applies. A managed CLAUDE.md is an organization-deployed instruction file that Claude reads as context. To pick between them, ask whether the requirement must hold no matter what Claude chooses to do.

**Choose managed settings when the answer is yes.** The client enforces settings rules regardless of Claude's decisions, so technical enforcement belongs there:

| You need to | Managed setting |
| :- | :- |
| Block specific tools, commands, or file paths | `permissions.deny` |
| Enforce sandbox isolation | `sandbox.enabled` |
| Set environment variables and API provider routing | `env` |
| Restrict the login method and organization | `forceLoginMethod`, `forceLoginOrgUUID` |

**Choose a managed CLAUDE.md when you want to steer behavior.** Its instructions shape what Claude does without being a hard enforcement layer. Three kinds of content fit:

- code style and quality guidelines
- data handling and compliance reminders
- behavioral instructions for Claude

**Don't assume the managed file is always present.** Developers can skip other CLAUDE.md files with the `claudeMdExcludes` setting, and that setting can't remove the managed one. A developer can, however, start a session with CLAUDE.md loading turned off altogether, and such a session goes without the managed content too. For that reason, a command that must never run should be blocked through a managed setting such as `permissions.deny`, with the managed CLAUDE.md reserved for guidance.